**Answering an `auto` pause with `user.tool_confirmation`**

`user.tool_confirmation` resolves a call that paused under the Claude Managed Agents `auto` policy, in which the server evaluates each tool call. A pause means the server reached no determination, and from there the flow matches `always_ask`: the session pauses until the client replies. Set `tool_use_id` to the `sevt_...` event ID of the call:

```json
{ "type": "user.tool_confirmation", "tool_use_id": "sevt_abc123", "result": "allow" }
```